If Claude Cowork spend, token, or message totals appear to fall while an Enterprise organization moves members to the unified Claude experience (Chat and Cowork brought together), the cause may be a missing category in the sum. For those members, neither the admin dashboard in claude.ai nor the Enterprise-only Analytics API files usage under Chat or under Cowork. It lands in "Chat and Cowork unified", which has to be added to the total.